**Q: Quick one: how is `claude-opus-5-6` selected for an agent in the Go SDK? Is `Model` a plain string?**

In Claude Managed Agents, the Go field takes a struct. You set `Model` to an `anthropic.BetaManagedAgentsModelConfigParams` value and put the model name in its `ID` field. It sits in `anthropic.BetaAgentNewParams` next to `Name`, `MCPServers` and `Tools`:

```go
agent, err := client.Beta.Agents.New(ctx, anthropic.BetaAgentNewParams{
    Name: "GitHub Assistant",
    Model: anthropic.BetaManagedAgentsModelConfigParams{
        ID: "claude-opus-5-6",
    },
})
if err != nil {
    panic(err)
}
```

The model is therefore part of the agent object. Agents are persistent, so run this call once during setup, store the returned `agent.ID`, and reference that ID when you create sessions. A session can override the model for itself only, using the `agent_with_overrides` form of `agent`.